# Comparing Three Zoom OAuth Requests: Exchange, Refresh and Revoke

The partner-built Zoom plugin in anthropics/knowledge-work-plugins has a token-lifecycle guide whose examples show three POST requests that a user-based Zoom integration makes. One trades an authorization code (the temporary value issued when a user approves the app) for tokens, one uses a refresh token to get a new access token, and one cancels a token.

| Request | URL | Parameters |
|---|---|---|
| Exchange | `https://zoom.us/oauth/token` | `grant_type: 'authorization_code'`, `code`, `redirect_uri` |
| Refresh | `https://zoom.us/oauth/token` | `grant_type=refresh_token`, `refresh_token=<token>` |
| Revoke | `https://zoom.us/oauth/revoke` | `token=<access_token>` |

Exchange and refresh share a URL and are told apart by `grant_type`. Revocation has an endpoint of its own.

Refresh and revoke share their headers. Both send a form-encoded body with `Content-Type: application/x-www-form-urlencoded` and Basic authorization made from the base64 encoding of `CLIENT_ID:CLIENT_SECRET`:

```javascript
headers: {
  'Authorization': `Basic ${Buffer.from(
    `${CLIENT_ID}:${CLIENT_SECRET}`
  ).toString('base64')}`,
  'Content-Type': 'application/x-www-form-urlencoded'
}
```

The exchange runs in the example's `/callback` handler. Because an authorization code can be used only once, the guide says to exchange it immediately on receipt, without caching, storing or delaying. If the response carries an `invalid_grant` error, the code expired (4733) or had been used already, and the handler asks the user to re-authorize.

Database handling differs as well. After an exchange the example saves the tokens it received, whereas after a revoke call it removes the user's stored tokens with `deleteUserTokens(userId)`.